**Catching an expired Claude Code login ahead of a failed request**

A developer doesn't have to wait for an error such as `Login expired` to learn that their claude.ai sign-in has lapsed in Claude Code. The state can be checked directly, without sending a prompt to the model: when the login is no longer valid, a row labeled `Login` reads `Expired — log in again`. The command that displays this row is `/status`.